A zoo's intranet tool labels each Claude project with department, habitat and grant in a single request. One submission is rejected, and the developer plans to "test" each label separately to find the culprit, assuming that nothing gets saved.

Splitting is the right technique, but the assumption is wrong. With Claude Platform's Admin API for project tags (in beta, header `ce-project-tags-2026-10-09`), errors that carry an `error_code`, such as `invalid_tag_value` or `unknown_tag_key`, don't name the tag responsible. Sending the tags one at a time reveals it.

Those single-tag requests are real writes, though. Every request that the API accepts takes effect. If department and grant pass while habitat fails, the project now has two of its three tags. The tool should record which tags were accepted, so that the developer can correct the failing one and send it afterward.